**Comparing the three groups of tools in the Qlane connector**

The Claude marketplace listing for Qlane, a connector that runs an app and tests it in a real browser, names 24 tools. The listing introduces the product with the line "AI writes your code. Qlane runs the app and tests it." Its tools can be sorted by the object they deal with.

| Group | Count | Tools |
|---|---|---|
| Projects, repositories and environments | 11 | `create_project`, `get_project`, `list_projects`, `resolve_project`, `list_source_repositories`, `create_environment`, `get_environment`, `list_environments`, `get_boot_check`, `request_environment_variables`, `request_test_credentials` |
| Test cases and test plans | 8 | `create_test_cases`, `draft_test_cases`, `get_test_case`, `get_test_case_drafts`, `list_test_cases`, `archive_test_case`, `create_test_plan`, `get_test_plan` |
| Test runs and findings | 5 | `get_test_session`, `list_test_sessions`, `get_test_result`, `get_qa_baseline`, `list_defects` |

The groups differ in the verbs that open their tool names. The project and environment group holds both tools that begin with `request_`, along with the single `resolve_` tool. Test cases are the only objects with a `draft_` tool and an `archive_` tool, and they have separate names for drafting and for creating. Test plans have a `create_` tool and a `get_` tool among the listed names.

The runs and findings group is the smallest, and every name in it starts with `get_` or `list_`. Test sessions have both forms, test results and the QA baseline each have a `get_` tool, and defects have a `list_` tool.